Consider a script that calls Claude Models on Google Cloud (Anthropic managed), is written on a workstation, and later ships to GKE. On the workstation, the developer runs `gcloud auth application-default login`. On GKE, as on Cloud Run or Compute Engine, the SDK client picks up the workload's attached service account by itself. Both paths are sources for Application Default Credentials (ADC). When authentication trouble appears, `gcloud auth application-default print-access-token` is the check that ADC works.